`${CLAUDE_PLUGIN_ROOT}` is the variable that the create-cowork-plugin skill, in Anthropic's knowledge-work-plugins repository, prescribes for intra-plugin paths, meaning references from one part of a plugin to another file inside it. Under the best practice named "Portability", the skill says to always use this variable and never to hardcode paths. Its implementation guidelines name two places where the rule applies: script paths in `hooks/hooks.json` and local server paths in `.mcp.json`.

```
${CLAUDE_PLUGIN_ROOT}
```